**Q: I installed the Zoom plugin for Claude and want working example code to look at. Does the plugin keep a list of Zoom's sample repos anywhere?**

Yes. The partner-built Zoom plugin in Anthropic's knowledge-work-plugins GitHub repository includes a reference file at `skills/general/references/community-repos.md`. Its title is "Official Zoom Sample Repositories", and it curates Zoom's own repositories, all hosted under github.com/zoom. Entries are grouped by product or SDK, and each table row gives the repository link, a star count where one is recorded, and a short description. The groups include Zoom Apps SDK, RTMS (Real-Time Media Streams), Team Chat & Chatbots, Cobrowse SDK, and Tooling & Utilities, along with Meeting SDK, Video SDK, REST API and Webhooks.